Legal work that follows a standard shape, with a lawyer checking it before anything moves downstream, is what Anthropic's in-house lawyers chose for their daily use of Claude. They built four workflows on that pattern: one for contract redlining, one for privacy impact assessments, one for reviewing employees' outside business activities, and one for marketing review. Anthropic describes all four in its guide titled "How Anthropic's Legal team uses Claude."